Anthropic's case study on Nevis, an AI platform for wealth management, cites an estimate that financial advisors spend up to 80% of their time on administrative work. It describes client data scattered across multiple siloed, outdated technology systems, with advisors spending hundreds of hours pulling data from one platform to another, managing CRM entries, drafting follow-up emails and documenting meeting notes. According to the case study, this slows advisors down, limits firm growth and restricts access to expert financial advice for millions of families.